**The plugin upload returned a 503, yet the files seem to exist on the server. How can both be true?**

Check `error.details.error_code`. If it reads `registration_pending`, the Claude Enterprise Plugins API is describing a partly finished result: your files were stored, but the plugin's skills could not yet be made available to members.

That differs from how people often read a 503, as a request that had no effect. In this API a 503 is usually a temporary failure, but uploads need care, because after a 500, a 503, or a lost response the upload might have been stored. With `registration_pending` you know that it was, so don't let a generic retry rule assume the upload never landed.